**Three MCP integration patterns for Claude Code plugins**

The mcp-integration skill in the plugin-dev plugin names three patterns for using Model Context Protocol (MCP) servers in a Claude Code plugin. In the Simple Tool Wrapper, a command uses MCP tools with user interaction, which suits adding validation or preprocessing before MCP calls. In the Autonomous Agent, an agent uses MCP tools for multi-step workflows without user interaction. In the Multi-Server Plugin, several MCP servers share one configuration, for workflows that span multiple services.